**Q: Sizing nodes for self-hosted Claude Managed Agents sandboxes on Kubernetes. Default CPU, memory and disk per sandbox?**

With the `cma-sandboxes` Helm chart's defaults, each sandbox (one pod per session) requests 0.5 CPU and 1 GiB of memory and is limited to 2 CPU and 4 GiB. Those numbers are set under `sandbox.resources`.

Storage comes in three parts:

- a 10 GiB `ReadWriteOnce` volume mounted at `/workspace`, sized by `sandbox.workspace.size`
- 2 GiB of scratch space at `/tmp`
- 2 GiB at `/mnt/memory`, which holds the session's memory stores

To use different resources or a different workspace size, set the two named settings in the YAML settings file you pass to Helm.